During a demo of a data-cleaning agent, a consultant wants the client to see each step show up on screen while the Managed Agents session (a beta resource) is still working. With the Anthropic CLI (`ant`), the output format decides how well this works. To see the events of a live `stream` command as they arrive, he passes this flag and leaves out `-r` (`--raw-output`):

```sh
--format yaml
```

Naming the format also matters on older versions: before `ant` 2.17.0, `stream` run at a terminal with no `--format` opens `explore`, an interactive TUI. The YAML choice is for a person watching the screen. If the consultant later turns the demo into a script, it should read the stream with `--format jsonl`, because the `yaml` form of lists and streams changes in `ant` 2.17.0 to one YAML list.